Paying peak rates only on calls that need them requires varying how much the model reasons from one call to the next. Routing and extraction steps can run with less reasoning, Anthropic suggests, while the call that produces a final recommendation should get more. On the Claude Platform, the per-call setting that makes this adjustment is the effort parameter.